Choosing a model for its ability to track remaining context window space narrows the field to two, Claude Haiku 4.5 and Claude Sonnet 4.5, and one of them carries a caveat. On platforms that Anthropic operates, one of these context-aware models is retired. Platforms operated by partners decide their own retirement schedules, so timing there can differ. The retired model is Claude Sonnet 4.5.